A recruiting firm wants Claude spend charged back per search, and its developer's first idea is to label each claude.ai project with the candidate's name and target salary.

Project tags fit the chargeback goal, but those labels are the wrong content. A project tag is a label that a Claude Enterprise organization puts on a claude.ai project. It has a tag key, the category reported on, and a value, the code itself. Everyone in the organization can see tag key names and values, so sensitive information should stay out of both.

A neutral code works: a tag key such as `cost_code` with a value such as `CC-4410`, while names and salaries remain in the firm's own system. The Admin API for project tags is in beta for eligible Claude Enterprise organizations and uses the `ce-project-tags-2026-10-09` beta header.